Growing influence makes a relationship more valuable, and the signal for it is a contact's promotion within the same company. A related signal calls for action: when a contact's title changes to a decision-maker role, the relationship strategy should be upgraded. Both readings are job/professional signals from the Contact Signals guide, a reference file used by the contact-research skill in the partner-built Common Room plugin for Claude.